**We want packages to come from our private registry. Can Claude Code's auto mode stop installs that go straight to public npm or PyPI?**

Yes. Name your private npm, PyPI, or other registry in the Internal package registry entry of `autoMode.environment`. This tells the classifier that reviews tool calls in auto mode that installs are supposed to route through it, and installs that bypass it for a public registry then get blocked. The slot defaults to `None configured`, so the classifier doesn't know about your registry until you add a line such as this one:

```json
{
  "autoMode": {
    "environment": [
      "$defaults",
      "Internal package registry: private npm registry at artifacts.example.com"
    ]
  }
}
```